`k12-lesson-plan-creation` packages, produced by a skill included with Claude for Teachers, separate what students read from what the teacher says. A student page shows only the student-facing wording of a task, which means an oral or teacher-led task prints nothing there. The lesson plan places the teacher's script beside the exact prompt that students will see. The script points to that prompt, for example "read the story in the box aloud", rather than quoting it a second time.